**We already run an MCP allowlist in Claude Code. I added Xcode's server to `allowedMcpConfigFlagServers`, yet it's still blocked. What did I miss?**

The server has to appear in `allowedMcpServers` too. `allowedMcpConfigFlagServers` (Claude Code v2.1.359 or later) lets Xcode pass its server with `--mcp-config` while `disableSideloadFlags` is on, but the allowlist blocks servers that match none of its entries, including `--mcp-config` ones. With Xcode installed in its default location, add this entry to `allowedMcpServers`:

```json
{ "serverCommand": ["/Applications/Xcode.app/Contents/Developer/usr/bin/mcpbridge"] }
```

If your allowlist names its other stdio servers rather than listing their commands, use the name form instead:

```json
{ "serverName": "xcode-tools" }
```

The choice matters because, as soon as the allowlist holds any `serverCommand` entry, every stdio server must match a `serverCommand` entry.